Grafana (self-hosted) is a plugin listed in the Claude marketplace at claude.com/marketplace/plugins/grafana-mcp. It is meant for self-hosted Grafana, or for any Grafana with a service-account token. The plugin gives access to dashboards, Prometheus, Loki, alerting, incidents and OnCall, and it reaches all of them through the Grafana MCP server, which is run locally in Docker.